**Does the Claude desktop app auto-update on Ubuntu? I figured it would just refresh itself in the background.**

No, the Claude desktop app doesn't update itself on Linux, where it is in beta. New versions come with your system's regular package updates, so you get them when you run:

```bash
sudo apt update && sudo apt upgrade
```

If you prefer not to use a terminal, your distribution's graphical software updater picks up new Claude Desktop versions too. These updates come from Anthropic's apt repository. If you installed the `.deb` with `CLAUDE_DESKTOP_ADD_REPO="false"`, that repository isn't registered, so you update by downloading and reinstalling the package or by registering the repository.